A home-brewing coach built on Claude produces long conversations about mash temperatures and fermentation problems. Its developer wants somebody to study the failed eval conversations every round, yet pasting them into the main working session would fill that session with transcript text.

In eval hill-climbing this reading goes to an analyzer: a single subagent spawned with the Claude Code Task tool. It examines the previous round's train-split traces (the transcripts of cases allowed for analysis) and returns a proposed change with a short rationale. The next round that needs analysis spawns a new analyzer instead of reusing the old one. One fresh subagent per round keeps transcript content from accumulating in the outer session's context. The eval run itself is handled differently: it is launched in the background and is not wrapped in a subagent.